The line between reading a tolerance and inferring one is drawn this way: a drawing's stated general tolerance may be applied to a feature lacking a callout, with the note cited, but a tolerance is never assigned from what is typical. To show how each value was obtained, every `specs` entry carries a `reading_basis`, one of `printed_callout`, `general_note`, `from_text` or `unreadable_flagged`. Claude goes through all dimensions and tolerances with view and zone, the datums as identified, and key characteristics by label. Claude for Manufacturing's customer-inquiry-intake skill sets these rules.